A workspace that is already linked can be used again by a platform that offers Anthropic's Enterprise Frontier Safeguards (EFS) to other companies, and the platform can also find buckets by looking them up. Both abilities belong to bucket lookup and setup for EFS customers. Buckets stay relevant after setup too, because each one has a daily check, and when a bucket fails it Anthropic usually emails the platform's organization rather than the customer. The platform should pass the news to a customer who holds that bucket, without relying on the email alone.